SSH and WSL sessions are excluded from file transfers with managed Model Context Protocol (MCP) servers, as Anthropic described the feature on December 16, 2026. Outside those two session types, a user can ask Claude to pass the session's files to a server and to save whatever files that server sends back. The eligible servers are the http ones listed in `managedMcpServers` in Claude Desktop on third-party (3P).